**I've reviewed code for years and know how vague comments get. Won't Claude Code's auto-fix blindly act on every remark a reviewer leaves?**

No. Auto-fix has Claude watch a pull request and investigate each review comment or CI failure, but not every event ends in a code change. If a reviewer's comment could be read in more than one way, or it touches something architecturally significant, Claude asks you before acting. If an event duplicates an earlier one or requires no change, Claude notes it in the session and moves on. Claude makes and pushes a change on its own when it is confident in the fix and the fix doesn't conflict with earlier instructions.